**An unmatched `server_tool_use` or `mcp_tool_use` block**

`server_tool_use` and `mcp_tool_use` blocks, which represent server tool and MCP connector calls in a Claude Messages API response, sometimes come without a result. A block has no result when no later block in that response uses its `id` as `tool_use_id`. The API runs the call once you send the next request. In a conversation with async tools, the response's `stop_reason` determines what that request should hold.